A publishing house tracks which cloud sessions belong to each book project. The developer's script works for newer projects but fails on an older one, even though the identifier was copied correctly.

That older project is a classic project. On the Claude Compliance API remote session list, `GET /v1/compliance/apps/sessions/remote`, the `project_ids[]` filter takes only the IDs of projects in the new projects experience. A classic project ID returns a 400 `invalid_request_error`:

```text
project_ids[] does not take this kind of project yet. Each session names its project in claude_project_id.
```

The fix is to call the same endpoint without `project_ids[]` and do the matching in the script: keep each session whose `claude_project_id` equals the classic project's ID. The developer should know one limit of this route, which is that the list without the filter leaves out some sessions.